**Q: Our Zoom Team Chat app runs fine on my laptop and breaks once deployed. Where do I start looking?**

Four common causes appear under "Works locally but not in production" in the Team Chat troubleshooting guide of the partner-built Zoom plugin (anthropics/knowledge-work-plugins).

The first is environment variables that were never set. Verify that they exist:

```bash
echo $ZOOM_CLIENT_ID
echo $ZOOM_CLIENT_SECRET
echo $ZOOM_BOT_JID
```

The second is serving over HTTP instead of HTTPS. The third is a port binding problem, fixed by taking the port from the environment:

```javascript
const PORT = process.env.PORT || 4000;
```

The fourth is the case where the credentials exist but the app loads the wrong `.env` file at runtime.